**Which tools come with Coupler.io for Claude?**

The Coupler.io listing in the Claude marketplace names four tools:

- `get-data`
- `get-schema`
- `list-dataflows`
- `get-dataflow`

Three of the names begin with `get-` and one begins with `list-`. Watch the spelling of the two that refer to data flows, the term Coupler.io's listing uses along with dashboards for what users connect to: `list-dataflows` is plural and `get-dataflow` is singular. The marketplace page shows these four under a Tools heading by name only, without parameters or individual descriptions. They belong to a listing whose stated purpose is connecting data from hundreds of sources and apps for analysis with Claude.